A team's repository checks in a `.claude/settings.json` that blocks messages between Claude Code sessions. Mei wants one scripted test worker, started with `claude -p`, to take instructions from her other sessions with nobody watching, and she doesn't want to edit the shared file.

The control she needs is `crossSessionInbound`, the setting in Claude Code's cross-session messaging (v2.1.224 or later on macOS and Linux, v2.1.234 or later on native Windows) that decides what a session does with incoming messages. She puts this in the worker's `--settings` value:

```json
{
  "crossSessionInbound": "accept"
}
```

The worker then takes messages even when the project's `.claude/settings.json` sets `hold` or `refuse`. Two places still win over it: a `hold` or `refuse` in managed settings or in `.claude/settings.local.json` continues to apply.